**We use Claude Platform on AWS. Do I still send my Anthropic API key to read an external key config?**

I copied a Bearer-token curl for api.anthropic.com and assumed it carries over unchanged.

The Claude Platform on AWS form differs: the call to the beta Get External Key endpoint goes to a regional AWS host and is signed with SigV4 using AWS credentials. It also sends a session token and an `anthropic-workspace-id` header:

```bash
curl https://aws-external-anthropic.$AWS_REGION.api.aws/v1/organizations/external_keys/$EXTERNAL_KEY_ID \
    -H 'anthropic-version: 2026-10-21' \
    --aws-sigv4 "aws:amz:$AWS_REGION:aws-external-anthropic" \
    --user "$AWS_ACCESS_KEY_ID:$AWS_SECRET_ACCESS_KEY" \
    -H "x-amz-security-token: $AWS_SESSION_TOKEN" \
    -H "anthropic-workspace-id: $ANTHROPIC_AWS_WORKSPACE_ID"
```

The region appears both in the hostname and in the signing string. The response is the CMEK external key config with the ID you supplied.